A region mismatch is one way for an Enterprise Frontier Safeguards (EFS) bucket to fail "Test setup", the Claude Console check that follows deployment: the bucket has to sit in the region entered in the Console. That region is `us-east-1` unless the Console shows another. It goes in the `--region` option of the single-stack command, alongside the Anthropic organization ID, the bucket name and the 20-character role digest:

```
aws cloudformation deploy --stack-name anthropic-storage-<RoleDigest value> --region us-east-1 --template-file <file> --capabilities CAPABILITY_NAMED_IAM --parameter-overrides OrganizationId=... BucketName=... RoleDigest=...
```